claude-tag-troubleshoot, the Claude Code plugin for setting up and debugging the @Claude agent, ships two skills and one command. The skills are `config-guide`, a reference for @Claude's configuration, and `debug-plugins`, a diagnostic for plugin and skill loading. The command is:

```
/claude-tag-troubleshoot:debug-plugins
```

It runs the `debug-plugins` skill against the current session.